Six months into a rollout of Claude Code, a developer productivity lead reads that other companies reported saving almost half of their developers' time. She doubts that an average from four organizations describes her teams and wants to check it against her own data.

Anthropic suggested exactly that check when it shared the IDC Business Value Solution Brief for Claude Code, the study that it sponsored, on December 3, 2026. It offered the study as a reference point for an organization's own evaluations and named three ways to test the assumptions against internal numbers. The first is the Claude Code analytics dashboard and its Value tab. Contribution metrics are the second, and they were in beta at that date. The third, smart reports, is for eligible Claude Enterprise customers, so she would need to confirm that her organization qualifies before counting on it.